Claude Code is not covered by the monthly API credits included with Claude Max, Ultra, and Team plans. If an organization holds only those credits and sends a request that they don't cover, such as a Claude Code session, Claude Code displays:

```text
Credit balance too low · Add funds: https://platform.claude.com/spending/billing
```

The link points to the Billing page in the Claude Console.